**Can our internal guide simply say "no beta header for the Files API"?**

*I maintain the team's notes on the Claude API and want one line that is always true.*

That line needs one exception attached. The Claude Files API has left beta and needs no beta header, except for session-scoped file listing. When a `files.list` request is filtered by `scope_id` to show the files of one Managed Agents session, it requires `managed-agents-2026-04-01`, the beta header for Managed Agents. The Anthropic SDK's `client.beta.files` doesn't add it, so developers must pass it themselves.

A second note is useful for anyone maintaining older code: requests that still send `files-api-2025-04-14` keep working, but they get the old beta response shapes.